# A pairing session: new setup token on an Argo CD install

Two engineers are repairing a Claude Enterprise MCP tunnel that Argo CD deploys as `mcp-tunnel`. An Owner has just given them a new setup token.

**Priya:** First, which certificate option do we use? With our own server certificate, setup doesn't run at all. That is also the option `kubectl apply` installs require.

**Dan:** We bring our own certificate authority (CA), not our own server certificate. Where does the token go?

**Priya:** Argo CD follows the Helm instructions where it has none of its own, so it goes in the `tunnel-setup` Secret under the key `setup-token`. If the old Secret holds a wrong credential, write down which one before this:

```bash
kubectl -n mcp-tunnel delete secret tunnel-setup --ignore-not-found
(
  printf 'Setup token: '; read -rs TOKEN; echo
  [ -n "$TOKEN" ] && printf %s "$TOKEN" |
    kubectl -n mcp-tunnel create secret generic tunnel-setup \
      --from-file=setup-token=/dev/stdin
)
```

**Dan:** It printed `secret/tunnel-setup created`. Docker Compose skips this, right?

**Priya:** Yes, setup prompts for the token there. Now set `setup.skip: false` and start a full sync. Leave the `mcp-tunnel` Secret alone. Since the CA is ours, `setup.skip` goes back to `true` afterward.

**Dan:** Setup passed.

**Priya:** Then we finish the procedure that setup interrupted, ask the Owner to revoke each still-active setup token we got for this install under **Setup tokens**, and delete `tunnel-setup`. Did setup add a CA, or does our procedure go on to serve a new certificate?

**Dan:** Neither.

**Priya:** So we check the tunnel's CAs now. Otherwise we would check after the new certificate is served.

A research preview tunnel must be on release 3.0.0 or later for these steps.